The agent's model object is where Managed Agents takes `speed: "fast"`, the setting for fast mode (Claude's faster inference configuration). Only Opus models are listed:

| Platform | Model | Status |
| --- | --- | --- |
| Claude API | Claude Opus 5.5 | Available |
| Claude API | Claude Opus 5 | Research preview |
| Claude Models on Google Cloud (Anthropic managed) | Claude Opus 5.6 | Available |
| Claude Models on Google Cloud (Anthropic managed) | Claude Opus 5.5 | Available |

Access on Claude Opus 5 requires contacting your account manager.